Two numbers puzzle Tomás, a freelance developer building a news assistant for a newsletter writer. He needs to say how widely MongoDB should look for similar articles, and separately how many should come back to be handed to Claude.

Both settings live in the `$vectorSearch` stage, the step of a MongoDB aggregation pipeline that performs the search on embeddings (numeric representations of text). The March 2024 Claude Cookbook tutorial on retrieval-augmented generation (RAG) with Claude and MongoDB writes it in Python like this:

```python
{
    "$vectorSearch": {
        "index": "vector_index",
        "queryVector": query_embedding,
        "path": "embedding",
        "numCandidates": 150,
        "limit": 5,
    }
}
```

`numCandidates` is the number of candidate documents to consider, here 150. `limit` caps the results returned, here the top 5 matches. With these values, Tomás's assistant weighs 150 candidates and at most five articles become context for `claude-opus-5-5`.